Conversation content, raw activity events, and individual user actions are governance and auditing data, so Anthropic directs those needs to the Compliance API and not to the product analytics APIs. A different case is someone at a Claude Enterprise organization who simply wants to view engagement and adoption figures without programming. That person can open https://claude.ai/analytics/activity, the Analytics dashboard in claude.ai.